Getting an analysis of a live web article from Python takes one Messages API call: put the URL in the user message and give Claude a tool that can retrieve it. That tool is web fetch. The version below, `web_fetch_20260318`, includes dynamic filtering (code-based trimming of fetched content), which `claude-opus-5-6` supports.

```python
client = anthropic.Anthropic()

response = client.messages.create(
    model="claude-opus-5-6",
    max_tokens=4096,
    messages=[
        {
            "role": "user",
            "content": "Please analyze the content at https://example.com/article",
        }
    ],
    tools=[{"type": "web_fetch_20260318", "name": "web_fetch"}],
)
print(response)
```

For basic fetching capped at five fetches per turn, the Python SDK entry is `{"type": "web_fetch_20250910", "name": "web_fetch", "max_uses": 5}`.